**Is "do not pay until the check passes" in a tool result enough?**

Our agent on `claude-sonnet-5-6` has the custom tools `verify_invoice` (slow) and `send_payment`. Using async tools on the Messages API, I answer the verification with `status: "running"` and add a sentence telling Claude to hold the payment. Safe?

**Answer:** Don't depend on that sentence. An async call lets Claude keep working while it runs, so Claude can call a risky tool, such as a payment or a deploy, before the approval or check has passed. The ordering has to be enforced in your own code rather than through Claude's reading of a tool result. For example, have the `send_payment` handler look up your application's own record of the verification and refuse to act until that record shows a pass.